The identifiers that Slack itself uses for a channel under another workspace have their own place in Anthropic's Terraform resource for Claude Tag channels, `anthropic_beta_claude_tag_slack_channel`. They are grouped in a nested, read-only attribute called `slack`. For the model and instructions schemas under `sources`, that attribute belongs to the `slack_grid_channel` block.

```text
sources.model.slack_grid_channel.slack
sources.instructions.slack_grid_channel.slack
```